**New tunnel pod sits at `Init:0/1`**

*No crash, no restart, it just stays there. Claude Enterprise MCP tunnel on Helm. Ideas?*

Check the Secret that holds the server certificate. When a new pod in a Helm rollout shows `Init:0/1`, look for whether that Secret is missing or lacks one of its keys.

If so, you have two ways to repair it: run setup again, or create `tunnel-tls` again.

Don't confuse this status with `Init:Error` or `Init:CrashLoopBackOff`, which send you to the log of the `check` container instead. Treat the stall as urgent, because the old pods keep serving only until they restart.